# Worked example: tracing `storage_not_approved` to an earlier ZDR mark

A platform on Claude Platform offers Enterprise Frontier Safeguards (EFS) to its customers. Requests for one customer, sent through a workspace with EFS on, are refused with a 400 `storage_not_approved` error.

The engineer first confirms that this is customer traffic, since the platform's own requests should not pass through that workspace. She then checks whether the requests carry an approved user profile ID. The ID is there, but the customer's EFS status reads `pending`.

Next she looks at the two features involved in these refusals, `storage` and `human_review_exemption`. Several minutes later `storage` is still `inactive`, so she turns to the inactive-feature fix. Her records show that the platform marked this customer as eligible back when it had only the zero data retention (ZDR) terms. Such a mark leaves `storage` `inactive` and can leave the status `pending`. Had the cause been different, she would have asked the Anthropic account team, or the sales team if the platform had none.

She finishes the organization's setup, EFS terms included, and asks the account team to confirm that this customer can be marked for EFS. She does nothing further until the reply arrives, because the remaining steps end the customer's ZDR. With confirmation in hand, she moves the customer's ZDR requests to 30-day retention; pausing them was the alternative. She removes the mark, marks the customer again and checks the status. The requests move to the EFS workspace only once Anthropic approves the user profile.

If refusals continue a few minutes after both features read `active`, her next step is to ask the account team.